Claude Opus 5.5 scans across large files and datasets before responding, so it handles messy real-world numbers without oversimplifying. A useful follow-up, once it has built a workbook from your data, is to push on the signal you most want to believe. For example, a hiring team that added a case study exercise in Q3 and feels that hire quality improved can ask whether the exercise is a real signal once base rates (how common success is overall) are factored in.